`McpServer` is the MCP TypeScript SDK class that the `build-mcp-server` skill's scaffold uses to create a server. It comes from `@modelcontextprotocol/sdk/server/mcp.js`, while its HTTP transport, `StreamableHTTPServerTransport`, comes from `@modelcontextprotocol/sdk/server/streamableHttp.js`. The constructor takes a name and version first, then an options object whose `instructions` string carries tool-use hints.

```typescript
import { McpServer } from "@modelcontextprotocol/sdk/server/mcp.js";
import { StreamableHTTPServerTransport } from "@modelcontextprotocol/sdk/server/streamableHttp.js";

const server = new McpServer(
  { name: "my-service", version: "0.1.0" },
  { instructions: "Prefer search_items before calling get_item directly — IDs aren't guessable." },
);
```